**`disable_operator_only_auth`: what stays and what goes**

`disable_operator_only_auth` is a Linked billing setting (Claude Platform OAuth, a Beta Service) that narrows what the operator service account can do. While it is on, the account still manages user profiles and still sends the requests that you pay for. Billing a linked customer by itself is what it loses. A request from the service account alone that sets `bill_to: "user_profile"` for a linked customer is refused with `403 user_profile_not_billable`.